**Security review of the new unified Claude experience**

The new unified Claude experience, shown to Enterprise admins as Chat and Cowork unified, starts each conversation as a chat and continues agentic work in an Anthropic-managed cloud sandbox. For its security review, most teams look at two components that are already familiar to them: Claude chat and Cowork in the cloud. A review of Cowork in the cloud that is already in progress carries over to the new experience.